# Questions and answers: what happens after Claude Code sends a cross-session message

These answers cover cross-session messaging, in which Claude uses the `SendMessage` tool to pass text between your Claude Code sessions. It requires v2.1.224 or later on macOS and Linux (including WSL 2) or v2.1.234 or later on native Windows, plus provider requirements.

**Does every message leave the sender?**
No. Claude Code refuses on grounds of size, frequency or target. It won't send a message over the size cap, nor one in a rapid burst that has reached what a same-machine session's inbox accepts. It also declines when a session beyond this machine is listed as unable to receive cross-session messages, or when a local reply target fails a safety check, a symlinked target being one case.

**Is a sent message always read?**
Not necessarily. The receiver's inbound controls decide whether it is delivered, held for your approval or a later permission mode or settings change, or refused and dropped.

**When does a busy session see it?**
During an active turn, the receiving Claude reads the message between tool calls.

**And an idle session?**
Claude Code begins a new turn there, with the message as its input.

**Does it use up anything?**
Yes. After delivery, a message counts toward usage the same way a prompt you type would.

**Can the other session answer?**
Generally, yes, by calling `SendMessage` back to the sender. Two groups of exceptions exist: certain cases of replies from other machines and cloud sessions, and setups that refuse messages or remove the `SendMessage` tool.